Sofia wrote a small launcher script that mints a fresh push token for every session, and now a status line she expects is absent from the logs. In a Claude Code self-hosted environment (public beta on Team and Enterprise plans), runners on her network execute cloud sessions, and her launcher is the wrapper script.

She is testing whether auto mode's server-side classifier review reaches her sessions, which takes Claude Code v2.1.341 or later on runner and session. With no `auto mode server check` line in the runner's log, the result is inconclusive. One of the checks is to confirm that any wrapper script keeps file descriptor 3 attached, so Sofia reviews how her script handles that descriptor. She can also search the log since the runner last started for a `[runner:warn]` line containing `Claude Code started without`, which can signal a dropped variable or file descriptor.